The word "undefined" keeps appearing in a JavaScript report at a vending machine operator, although the code checks `activity.status === null` before printing. The report lists security sign-off changes from the Activity Feed of Claude's Compliance API.

The check misses keys that are not there at all. On an `org_security_control_attestation_updated` activity, which records a change to an attestation on the Security posture page, three fields can be absent:

- `status`, when the attestation was cleared.
- `previous_status`, when `action` is `attested`, meaning that the control had no attestation before.
- `review_date`, when the attestation was cleared or was saved with no end date.

A missing key and a `null` value should be treated alike, which `??` does in one step:

```javascript
const status = activity.status ?? null;
const previous = activity.previous_status ?? null;
const endDate = activity.review_date ?? null;
```